After upgrading the Zoom Video SDK for macOS, two things need to be checked again: the app's framework linkage and its entitlements. Desktop framework integration and signing settings, for their part, are meant to stay stable per release. This guidance comes from the compatibility notes of the macOS Video SDK versioning reference in the Zoom plugin for Claude, a partner-built plugin in anthropics/knowledge-work-plugins.